Whether you get a chance to back out of a logo swap depends on where your Linked billing app (Claude Platform OAuth, beta) stands. In **Testing**, **In review**, or **Not approved** status there is no prompt, because uploading or removing the image on the **Appearance** tab saves it right away. That includes a live app with a change already in review. Otherwise a live app shows a dialog box first, where canceling keeps the old logo and the new one goes through only when you click **Send to review**.